# Worked Example: Setting Up a Team's Plugins and Skills in Claude Code

Suppose a team distributes plugins and skills through its own plugin marketplace, hosted in a Git repository that contains Git LFS files. The team runs Claude Code 2.1.153.

**Cloning the marketplace.** The developers don't need the LFS files, so the maintainer uses `skipLfs`. Version 2.1.153 added this option to `github` and `git` marketplace sources, and it skips Git LFS downloads on both clone and update.

**Making plugins discoverable.** The admin adds the team's marketplace to `pluginSuggestionMarketplaces`, a managed setting from 2.1.152. It allowlists the org marketplaces whose plugins may be suggested in context-aware tips. If the organization is on Enterprise and wants claude.ai cloud MCP connectors loaded alongside `managed-mcp.json`, the admin can also use `allowAllClaudeAiMcps`, added in 2.1.149.

**Installing skills at startup.** A `SessionStart` hook installs a skill and returns `reloadSkills: true`, so the skill is available in the same session. The hook can name the session as well, through `hookSpecificOutput.sessionTitle`, on startup and resume. A developer who adds a skill later types `/reload-skills` to re-scan skill directories with no restart. All three came in 2.1.152.

**Narrowing a skill.** The skill's author sets `disallowed-tools` in the frontmatter, which removes tools from the model while the skill is active. Slash commands accept the same field, also since 2.1.152.

**Cleaning up.** To retire an old marketplace, a developer runs `claude plugin marketplace remove`, which since 2.1.152 accepts `--scope user|project|local` just as `marketplace add`, `install` and `uninstall` do.

**Measuring.** The admin opts in to the 2.1.152 OpenTelemetry metric attribute `app.entrypoint`, which records the session entrypoint:

```bash
OTEL_METRICS_INCLUDE_ENTRYPOINT=true
```